# Code review: a lighter rule for Dependabot in Claude Approvals

A teammate proposed this rule for `.claude/approvals.yml`, the Claude Approvals policy file:

```yaml
  - purpose: "Dependabot updates need fewer people."
    paths: ["**"]
    verdict: { claude: comments, seats: 2 }
    override:
      - { if: "ANY pr/authors = bot:dependabot", verdict: { claude: approves, seats: 1 } }
```

**Structure: fine.** `verdict` sets what Claude does and who has to approve, and `override` lists other verdicts, each under a condition. The rule has no `if` key of its own, so that condition defaults to `true`.

**`ANY`: please change.** `pr/authors` holds the known authors: accounts that wrote or pushed a commit, plus the account that opened the pull request. This override lightens the verdict, and with `ANY`, one listed author relaxes the rule for everyone else's commits. Use `ALL`:

```yaml
      - { if: "ALL pr/authors = bot:dependabot", verdict: { claude: approves, seats: 1 } }
```

The advice flips for a condition that makes a verdict stricter. There `ANY pr/authors` is right, because under `ALL` a single unlisted author switches the condition off.

**Alternative.** `pr/opened_by` holds the account that opened the pull request. An override on `pr/opened_by = bot:dependabot` stops lowering what the rule asks for after someone else pushes to the bot's pull request.

**Quoting: correct.** A `bot:` name takes no quotes inside the condition, and neither does a team or a fact without a `!`. A login, a branch pattern, or a whole `!` item in a list of people takes single quotes. Compare `"ALL pr/authors = ['ana-acme', acme/payments]"` and `"ANY pr/authors = [humans, '!acme/interns']"`.